Two colleagues are filling out a network change ticket. Their company wants Claude Desktop on third-party (3P) to send session activity to an in-house OpenTelemetry collector. One of them has drafted an edit to the list of hosts the agent may reach, and the other thinks the change belongs with the firewall team.

The second colleague is right. For the telemetry export in Claude Desktop on 3P, the collector's host has to be allowed on the perimeter firewall. If `otlpEndpoint` is `https://otel-collector.example.com:4318`, the host to allow is `otel-collector.example.com`.

The drafted edit can be dropped. The agent egress allowlist, set with `allowedEgressHosts`, isn't consulted for the export, so the address in `otlpEndpoint` needs no entry there. The ticket only has to cover the firewall rule.